Clicking "Next" in a tax-course quiz site sometimes opens a sidebar, and the developer of a course-testing agent on `claude-opus-5-5` wants to tell Claude so without spending another call.

The SDK browser toolset class (beta, Python and TypeScript) allows a short note. Driver members that aren't `screenshot`, `zoom`, `navigate`, one of the four tab members or one of the six string-returning members can return nothing or one line of text. `left_click` is one of them.

With no return value, Claude reads a brief confirmation such as `Clicked.`. When her `left_click` returns `A sidebar opened.`, Claude reads the confirmation first and then that line in its own text block. The successful result ends with the `browser_state` block.

The SDK doesn't hide local paths in the returned line, so any file path she includes there is visible to Claude.